Lucía wants an hour-by-hour view of claude.ai Project spend for her Claude Enterprise organization, covering a full month. The Claude API's beta Get Cost By Dimension endpoint (`GET /v1/organizations/analytics/cost`, header `anthropic-beta: analytics-usage-cost-2026-08-24`) limits such queries.

Grouped only by `claude_project_id`, by Project tags, or by both, the range may span at most 3 days with `time_bucket_width` "1h" and at most 6 hours with "1m". `cost_type` and `token_type` don't count as other dimensions. A parent organization's API key can group by `claude_project_id` only with daily buckets or none, and can't group by a Project tag.

Adding any other dimension, such as `model`, requires daily buckets or none, an `ending_at`, and a range of at most 3 days. A parent organization's key can't group that way. Lucía, using her own organization's key, fetches the month in 3-day hourly slices.